`transcripts_storage_required` can come back when an Admin API attach request for Enterprise Frontier Safeguards (beta) customer-owned storage on Claude Platform is sent without the `transcripts_storage` field. Two remedies are available. You can use a bucket that is able to receive Transcripts and Safety Cases, or you can get in touch with your Anthropic account team.